Effort cuts are a cost lever with a shrinking payoff in an eval-driven search for a cheaper Claude app. Every step down in the effort level saves less money than the previous step did, and the variance of results grows along the way. This shape was measured on representative benchmark evals, so an app's own eval should confirm it. Because savings saturate while results get noisier, the descent has a defined end: stop inside the noise band, the range of chance variation in the eval.